`--channels` is the launch flag that lets messages to a Discord bot reach a Claude Code session by way of the Discord channel, a research preview plugin. With the plugin installed and its token configured, exit Claude Code and start it again:

```bash
claude --channels plugin:discord@claude-plugins-official
```

At the Claude Code prompt, reconnect the plugin's MCP server so that it starts with your token:

```
/mcp reconnect plugin:discord:discord
```

`Reconnected to plugin:discord:discord` appears when it starts.